The `cold-start-interview` skill in Anthropic's Commercial Counsel plugin (`commercial-legal`, repository anthropics/claude-for-legal) makes room for practices outside its standard categories, naming international arbitration, public international law, amicus-only work, academic consulting, pro bono panels, tribal court, military justice and maritime as examples. Claude invites such a user to describe the practice in their own words, builds the practice profile from that description, and flags which template fields were filled, adapted, or left empty because they don't apply. The skill's stated reason: "A profile built from a forced fit is worse than a sparse profile built from what's actually true."